**Q: We set `CLAUDE_CODE_DISABLE_NONESSENTIAL_TRAFFIC` on our machines. My understanding is that Claude Code can still discover our gateway's models with it on. Have I got that right?**

You have, as of Claude Code 2.1.257. That release changed gateway model discovery, which is turned on with `CLAUDE_CODE_ENABLE_GATEWAY_MODEL_DISCOVERY=1`, to run even when `CLAUDE_CODE_DISABLE_NONESSENTIAL_TRAFFIC` is set. The reason is that discovery only queries your own gateway. The same release added support for a gateway-supplied `description` on the discovered entries in the `/model` picker. If the gateway provides no description for an entry, that entry still reads "From gateway".